In scope, the `claude-api` Agent Skill spans two Anthropic surfaces and eight languages. The surfaces are the Messages API and Claude Managed Agents (beta); the languages are Python, TypeScript, C#, Go, Java, PHP, Ruby, and cURL. Its reference material is detailed and current. Claude does not read all of it at once: progressive disclosure limits loading to the docs matching the project's language, the surface in use, and the task at hand, which keeps context efficient.